Once a quarter, a shipping-container leasing firm asks Claude for an exhaustive analysis of its fleet strategy. The analyst building the tool wants the most thorough answer possible and is willing to let Claude spend whatever tokens it takes.

The top level of the effort parameter, `max`, matches that request. It places no constraint on token spending other than the output token limit, and it is intended for tasks requiring the deepest possible reasoning and most thorough analysis. In a Python Messages API call it is written `output_config={"effort": "max"}`.

Availability is limited, so the model choice matters. Claude 4.7 and later models support `max`. Beyond those, only Claude Mythos Preview, Claude Opus 4.6 and Claude Sonnet 4.6 do. Claude Opus 4.5 (`claude-opus-4-5-20251101`) supports effort but not this level.